**A finished session keeps its record**

After an agent finishes its task on your hardware, the session's transcript remains. Claude Managed Agents (beta) treats sessions as stateful resources, so a transcript is kept up to the point at which you delete it. Running tools in a self-hosted sandbox leaves this behavior in place. Apart from self-hosted Managed Agents under Legacy ZDR, the feature is not eligible for zero data retention (ZDR).